The `hyperformula` skill belongs to Handsontable Skills, a plugin in the Claude marketplace. It is meant to be used when the user works with HyperFormula, abbreviated HF, which the skill's description calls "a headless, open-source TypeScript spreadsheet calculation engine." One of the cases that the description lists for using the skill is a user mentioning HyperFormula or HF.